Teams that keep their code on GitHub, GitLab, Bitbucket, or Azure DevOps can all have Claude Code open and review a pull request for them, or a merge request in GitLab's vocabulary. The repository doesn't have to live on a public host, because a server that your company runs can be set up as well. The command that works with these four hosts is `/ship`.